`getToken`, defined in `utils/token.js` of the Zoom plugin's S2S OAuth with Redis example, requests a Zoom Server-to-Server OAuth access token. It sends an axios POST to `https://zoom.us/oauth/token` with the `Content-Type` header set to `application/x-www-form-urlencoded`. The body holds two fields, encoded with the `query-string` package (imported as `qs`):

```javascript
qs.stringify({
  grant_type: 'account_credentials',
  account_id: ZOOM_ACCOUNT_ID
})
```

`ZOOM_ACCOUNT_ID` is read from `process.env`.